When a teacher wants a history or social studies lesson, the plan needs rules specific to that subject: inquiry shaped by the C3 arc, one lesson that has a place inside a larger unit, and primary sources that are pointed to. In the anthropics/k12-teacher-skills repository on GitHub, these instructions for Claude live in `references/social_studies.md`, which the `k12-lesson-plan-creation` skill reads for those two subjects.